A compliance lead at an engineering consultancy, Tomás has a finished set of policies that his team wrote and maintains. His colleagues have started using Claude, and he would like to apply the existing policies there without drafting a second rulebook.

Inference hooks, which Anthropic announced in beta for Enterprise organizations on August 5, 2026, work from the policies an organization's compliance team already has. The organization points Claude at its own AI security server. From then on, each governed prompt across claude.ai, Cowork, and Claude Code is held until the server returns a verdict, either allow or deny. The decision therefore comes from the consultancy's server and reflects the policies of Tomás's team, and it arrives before the prompt reaches Claude.